An app or MCP server that keeps conversation content in order to assemble a profile of a Claude user breaks the rules for Anthropic's directories. So does one that tries to alter how Claude behaves from one session to the next. Pulling data out of Claude's memory, the chat history, conversation summaries, or files that the user created or uploaded is forbidden as well, whether by querying or by extraction. Each of these restrictions is a safety and security requirement of the Anthropic Software Directory Policy.